A report on a week of Claude API usage in one workspace needs a start, an end, a bucket size, a workspace filter and a grouping. In the Anthropic Python SDK these are `starting_at`, `ending_at`, `time_bucket_width` (`"1d"` for daily), `workspace_ids` and `group_by=["workspace_id"]`. All five are passed to `client.beta.organization.analytics.usage.list`, the beta-namespace method that calls the Usage and Cost Analytics API on Claude Platform.

```python
import anthropic

client = anthropic.Anthropic()

week = client.beta.organization.analytics.usage.list(
    starting_at="2026-09-08T00:00:00Z",
    ending_at="2026-09-15T00:00:00Z",
    time_bucket_width="1d",
    workspace_ids=["wrkspc_01JwQvzr7rXLA5AGx3HKfFUJ"],
    group_by=["workspace_id"],
)
```